Financial Datasets, according to its listing in the Claude marketplace, gives Claude access to structured, real-time stock market data. The stated coverage is 27,000+ U.S. tickers, a ticker being the short symbol under which a security trades. That figure counts both active tickers and delisted ones, meaning those no longer listed on an exchange.